When the agent in a Claude Managed Agents session calls a custom tool such as `run_tests`, the TypeScript client needs to know which tool, with what input, and whether to run it. One stream event answers all three through `name`, `input` and `evaluated_permission`: it is `agent.custom_tool_use`. The snippet handles the `"allow"` case; `callTool` is a function that the developer writes.

```typescript
if (event.type === "agent.custom_tool_use" && event.evaluated_permission === "allow") {
  await client.beta.sessions.events.send(session.id, {
    events: [
      {
        type: "user.custom_tool_result",
        custom_tool_use_id: event.id,
        content: [{ type: "text", text: await callTool(event.name, event.input) }],
      },
    ],
  });
}
```